Wiping the entry would make the error go away, reasons an engineer at a photo-printing service, and on that narrow point he is right.

When the Security posture page in claude.ai refuses a save because the organization cannot see an attestation's comment, clearing the attestation does end the refusal. An attestation is the value saved on a control, and clearing removes it at two costs. The hidden comment is deleted, and the deletion cannot be undone. An attestation that is still in effect also ends. Afterward, the page does not always offer a way to attest on that control again.

Since nobody in his organization can read the comment on the page, in the downloaded report, or through the Compliance API, he would be deleting text unseen. The message itself asks him to contact the Anthropic account team before clearing, and that is the order to follow.